An onboarding guide at a furniture-design startup describes the agent that computes cutting lists in a hosted container. One sentence claims the service "has no zero-retention option in any setup." The developer revising the guide suspects that this is slightly too absolute.

It is. Claude Managed Agents (beta) is not eligible for zero data retention (ZDR) except in a single case: self-hosted Managed Agents under Legacy ZDR. Self-hosted means the sandboxes run on your own infrastructure, and both conditions have to hold.

The startup's Python SDK code creates a cloud environment, which is outside that case:

```python
environment = client.beta.environments.create(
    name="cutting-lists",
    config={
        "type": "cloud",
        "networking": {"type": "limited", "allow_package_managers": True},
    },
)
```

Environments with `type: cloud` are not ZDR eligible. The revised sentence should say that the cutting-list agent is not eligible and name self-hosted under Legacy ZDR as the lone exception.